Every skill in the IP Counsel Plugin of Anthropic's claude-for-legal repository begins by reading the practice profile, the user's `CLAUDE.md` description of their IP practice. If the profile still contains placeholders, the skill stops and tells the user to run the setup interview:

```
/ip-legal:cold-start-interview
```

No generic fallback exists. The plugin's README gives the reason: "a generic IP posture is worse than no posture."